Rotation that you run on your own schedule, with the secret held in a secrets manager, is the situation where a Claude Developer API key can go without an expiration date. For that case, the API keys page of the Claude Console has an option alongside its presets and its custom date and time: **Never**. One condition removes it. Organizations with a maximum expiration policy, which caps how long keys can last, don't see the option at all.